To give every Plugin without its own setting the organization-wide setting `available` in one of a Claude Enterprise organization's plugin marketplaces, send JSON with `default_installation_preference` to the marketplace's URL. `$MARKETPLACE_ID` holds the marketplace ID, and `$ANTHROPIC_API_KEY` holds an Admin API key scoped `write:plugins`.

```bash
curl https://api.anthropic.com/v1/organizations/plugin_marketplaces/$MARKETPLACE_ID -H 'Content-Type: application/json' -H 'anthropic-version: 2026-10-21' -H "Authorization: Bearer $ANTHROPIC_API_KEY" -d '{"default_installation_preference": "available"}'
```

This curl command calls the Update Plugin Marketplace endpoint of the Claude API's Plugins API.